When Claude Code in the terminal or in VS Code disregards everything from an organization's Enterprise Admin Console on a particular computer, including the hooks (commands the console delivers to run on the developer's machine), the computer's own configuration may be the reason. Claude Code ignores the console entirely on a computer whose Claude Code managed settings don't name that organization.